When a Zoom app is meant for other users or accounts and the device has a browser, the `zoom-oauth` skill in the Zoom plugin for Claude points to a General app with the grant type `authorization_code`. A public client, meaning one unable to keep secrets such as a mobile app or SPA, adds PKCE (Proof Key for Code Exchange). Known in the industry as three-legged OAuth or the Authorization Code Grant, this use case is called User Authorization.